An architect presenting floor plans to clients puts her screen up in the firm's web meeting room, but the clients keep seeing only faces. Ravi, the firm's developer, has to make the plans appear when she starts and disappear when she finishes.

In the Zoom Video SDK for Web, `active-share-change` fires when someone starts or stops screen sharing, with the payload `{ state, userId }`. The Zoom plugin's event-handling guide branches on `state`:

```javascript
client.on('active-share-change', async (payload) => {
  const { state, userId } = payload;

  if (state === 'Active') {
    const element = await stream.attachShareView(userId);
    document.getElementById('share-container').appendChild(element);
    showShareView();
  } else {
    await stream.detachShareView(userId);
    hideShareView();
  }
});
```

When `state` is 'Active', `attachShareView` returns an element, and Ravi appends it to a share container on the page. For any other state, the handler detaches the share view for that `userId` and hides it.